An open-source maintainer publishes a Claude Code plugin. Its npm source points at a git repository, and one of its dependencies comes from a folder on disk. After users update Claude Code, they report that the install is refused, and he wonders what he broke.

The cause is a rule in Claude Code 2.1.286, which changed plugin installs in two ways. First, installs refuse npm sources that are git repositories or folders. Second, plugin dependencies are installed only from registry packages.

His plugin runs into both parts. The npm source that points at a git repository is refused, and the dependency taken from a folder is not a registry package, so it is not installed. To fit the 2.1.286 rules, the npm source can be neither a git repository nor a folder, and each dependency has to be a registry package.